At the end of each season, a fashion label's developer runs a command-line tool that clears out old material through Claude Platform's Compliance API. One item will not go away. He adds longer and longer pauses between attempts, and the reply remains 409.

A 409 Conflict says that the request clashes with the resource's current state. It is not one of the transient errors, so backoff is the wrong tool: the state has to change before another attempt makes sense. A typical resolution is detaching child resources, and retrying afterward.

His tool can treat a 409 as a three-step job. It halts attempts on that item, surfaces `error.message` so that he can see what was reported, and sends the request again only once the conflict has been resolved. The same order applies to any Compliance API request that returns 409, whether or not it is a delete.